`low` is the effort level to start from when adopting Claude Sonnet 5.6 on the Claude API. Effort is set through `output_config.effort`, and it matters on this model because Claude Sonnet 5.6 always thinks: thinking cannot be switched off, and it can add cost and latency to a request. Beginning at `low` limits both. Leave the `thinking` parameter out of the request and set only the effort:

```json
{"output_config": {"effort": "low"}}
```